**Using the MCP connector. What should I check before pointing it at Claude Opus 5.6?**

There are two MCP (Model Context Protocol) steps. The first is to pin your MCP tool lists if you use the MCP connector. Pinning is a beta feature. The second concerns server names: if the API rejects an MCP server, rename that server.

Both steps apply when you migrate Messages API code to Claude Opus 5.6 from Claude Opus 5.5, Claude Opus 5, Claude Opus 4.8, 4.7, 4.6, 4.5, or 4.1, Claude Sonnet 5.5, or Claude Sonnet 5.